**When the output doesn't fit the required shape**

Kwame's order-processing service asks Claude for data in a fixed structure and lets it call a tool that updates shipments. When a reply arrives malformed, his helper function patches the missing fields and runs the tool call anyway.

The Claude Messages API flags this case in the response's `stop_reason` field, which gives the reason the response stopped. The value `"schema_enforcement_failed"` means the model's output didn't match the schema of his output format or strict tool.

```json
{"stop_reason": "schema_enforcement_failed"}
```

The handling has two parts: discard the response, and don't run its tool calls. Kwame should remove the patching step for this case and check `stop_reason` before any tool executes. A shipment update found inside such a response must be skipped, even if its arguments look plausible on inspection.